A reserved internal IP address is what a load balancer or Ingress in front of Claude apps gateway on Google Cloud should be created with. The order is to reserve the address first and then create the front end using it. This applies to an internal Application Load Balancer in front of Cloud Run and to a GKE Ingress of class `gce-internal`. The front end's own IP address is also one of the entries in the `listen.trusted_proxies` field of `gateway.yaml`.